The identity team at a hotel booking service insists that every application register before it can obtain tokens. A developer connecting the company's self-hosted Claude Managed Agents server registers it, receives an ID, and then hunts through the settings for somewhere to put a matching password.

No such place exists. With workload authorization grants, the server asks the OAuth authorization servers listed in `agent_identity.wag.authorization_servers` for an agent's access token. An entry takes an optional `client_id`, the OAuth client ID, which you set if the authorization server needs a registered client. The agent identity signing key, the key that signs agent tokens, authenticates that client, so there is no client secret.

```yaml
agent_identity:
  wag:
    authorization_servers:
      - issuer: https://auth.example.com
        urls:
          - https://mcp.example.com/bookings
        client_id: booking-agent
```

The setting is file-only. `client_id` has no default and can be left out when registration isn't needed.